A growth engineer at a ticketing startup notices that the ad dashboard shows more purchases than the company's own records. He wonders whether started checkouts, repeat counts or his team's test orders are inflating the number.

In the Claude marketplace, the Ads Reporting & Optimization plugin from Automations.app has a skill named ads-conversion-event-qa that addresses this kind of check. It gives Claude two instructions. The first is to map the business milestone, here a ticket purchase, to the exact platform event and first-party event. The second is to distinguish four things: initiation, successful completion, test traffic and unique conversion.

Each of the engineer's suspicions lines up with one of those distinctions. A started checkout is initiation and not successful completion, test orders are test traffic, and repeat counts bear on unique conversion.